**Allow "Skip all approvals" mode**

Allow "Skip all approvals" mode is a setting in Organization settings on Claude Enterprise plans. With it off, users can't let Claude act without asking for approval, and that covers using tools, editing files, and browsing websites. In the new unified Claude experience, which brings chat and Cowork together under the Chat and Cowork unified setting, it specifically applies to scheduled tasks and the built-in browser.